# Code review: a first Python script for Claude Models on Google Cloud (Anthropic managed)

A teammate submitted this script and run instructions.

```python
# TODO: request an Anthropic API key
# Host: aiplatform.googleapis.com
from anthropic import AnthropicGoogleCloud

client = AnthropicGoogleCloud()
message = client.messages.create(
    model="claude-opus-5-5",
    max_tokens=1024,
    messages=[{
        "role": "user",
        "content": "Hello, Claude",
    }],
)
print(message)
```

```bash
export ANTHROPIC_GOOGLE_CLOUD_PROJECT="my-project-id"
python first_reply.py
```

**The client class is right.** `AnthropicGoogleCloud` is the Python SDK client for the Anthropic managed service. Code that uses `AnthropicVertex` belongs to the other service, Google managed, which has a different setup.

**Correct the host comment.** `aiplatform.googleapis.com` is an Agent Platform host, a sign of Google managed. Request URLs for Anthropic managed use `claude.googleapis.com`. The Google Cloud console draws the same line: Anthropic managed is a labeled option on the Claude Platform page, whereas Claude models on the Model Garden page indicate Google managed.

**Delete the TODO.** No Anthropic API key is needed, because this service doesn't use API keys. Access comes from Google credentials, and the client obtains its Google access token from Application Default Credentials (ADC). The instructions should include the ADC sign-in for local development.

**Add the missing variable.** The client needs two environment variables, one for the project ID and one for the workspace ID, and both must be set in the terminal that runs the script. With your own IDs substituted, the corrected instructions are:

```bash
gcloud auth application-default login
export ANTHROPIC_GOOGLE_CLOUD_PROJECT="my-project-id"
export ANTHROPIC_GOOGLE_CLOUD_WORKSPACE_ID="wrkspc_01AbCdEf23GhIj"
python first_reply.py
```